A QA engineer is auditing a Model Context Protocol (MCP) integration and wonders whether the schema-version rule covers only what tools accept, or also what they return and the information requested from users. SEP-1613, created on 2025-10-06, sets out where its JSON Schema 2020-12 default applies.

The first place is the `tools/list` response, where both `inputSchema` and `outputSchema` are covered. The second is the elicitation field `requestedSchema`, which the SEP lists under the `prompts/elicit` request. The third is any future MCP feature that embeds JSON Schema definitions. His test plan therefore checks all three named fields, treating each schema without a `$schema` declaration as 2020-12. SEP-1613 is a Final historical document that does not track later protocol changes, so he takes request names and requirements for today's tests from the current MCP specification.